Only the link target and the label tell them apart: one sample has `href="/auth/claude"` with the text "Sign in with Claude", and the other has `href="/claude/billing/link"` with "Link your Claude organization". Everything else in Anthropic's HTML, including `class="claude-button"` and the inline SVG logo, is repeated unchanged. The first sample is the Claude sign-in button and the second is the Claude Linked billing button. They have the same design, and both are part of Claude Platform OAuth, a beta that can change and might not be suitable for production use.